**Q: Some of our code has to run before login. How does Claude Security's early reachability audit tell that apart from code that's exposed by accident?**

It asks whether the code's function requires running before the boundary, meaning authentication, victim interaction, or a required protocol state transition. The early reachability audit, stage 2 of the attack-surface-analysis skill in the Claude Security plugin for Claude Code, uses two labels. An item is **intended-early** when its function needs early execution: identity cannot be checked without parsing the credential, and a session cannot be negotiated without parsing the hello. An item is **unintended-early** when nothing about its function requires early execution and the reachability comes from dispatch structure, a missing or late guard, or an ordering accident.